**Did I get the base URL wrong? There's a 404 during agent creation**

*My instinct says 404 equals bad URL. I pointed the `ant` CLI at my own Claude Managed Agents server, applied the agent file, and saw something about an organization and workspace.*

That particular message isn't a sign of a bad URL. On a self-hosted Claude Managed Agents server, this command:

```bash
ant apply --yes quickstart-agent.md
```

begins by warning that it `could not determine the organization and workspace`, together with a `404` error. Then it carries on and creates the agent. The warning is expected whenever the server is your own, so there is nothing to fix. Move on to looking up the agent's ID with `ant beta:agents list` and starting a session.